For technical analysis inside Claude, a user might want RSI or MACD, or perhaps Bollinger Bands, Ichimoku or SuperTrend. All of these, together with EMA, SMA, ATR, Stochastic and VWAP, belong to a set of 100+ technical indicators that one financial data connector in the Claude marketplace can calculate. The connector that offers them is Twelve Data.